**An unattended run and a paused tool call in Claude Managed Agents**

Leaving a paused tool call alone never resolves it: in Claude Managed Agents the call waits indefinitely. Consider an agent left to run overnight that issues a `bash` call requiring confirmation. In the morning the call is still pending, and unless async tools are in use, new messages are blocked behind it. Such calls are recognizable by a tool-use event whose `evaluated_permission` is `ask`. Runtime code should answer every one of them as its event comes in by sending `user.tool_confirmation`.